**Token or password: picking the credential type for a bundle**

How a service authenticates decides the credential type that a Claude Tag bundle needs. A service that wants a username and password gets them through the `username` and `password` fields, under the type `basic`. A service that expects an API key or token in an HTTP header gets a `headers` list, where each entry looks like `{"name": "Authorization", "value": "Bearer $BILLING_API_KEY"}`, under the type `bearer`. Either type is set in `auth.type` when calling the Claude Tag API, which is in beta for organizations on a Claude Enterprise plan.